Rafael, a backend developer, has been asked to hook the company's OAuth 2.0 token server up to Claude in Slack. He doesn't know which settings screen to open or whether his own account is allowed to do it.

The place is the **Federated agent access** page, found under **Claude Tag** in the admin settings sidebar, at `https://claude.ai/admin-settings/claude-tag/federated-cloud-access`. On that page, the **Authorization servers** section holds the **Connect an authorization server** button. An authorization server connection lets Claude exchange a short-lived identity token for one of the company's access tokens and call its APIs.

Only two kinds of people can connect a server: an organization Owner, or an admin with full Claude Tag management permission. If Rafael is neither, he can configure the server side himself and have someone in one of those roles do the console steps.